**My habit is to pull any backend that fails its readiness check. Should I do the same with the self-hosted Agent Proxy?**

Only when you run more than one copy. The health listener of Claude Code's self-hosted Agent Proxy (beta), a plain HTTP port set by `SELF_HOSTED_AGENT_PROXY_HEALTH_ADDR`, answers two requests. `GET /healthz` returns 200 for as long as the process is running. `GET /readyz` returns 200 once Anthropic has accepted a heartbeat from the proxy.

With several copies behind a load balancer, configure it to take out any copy whose `/readyz` answers 503. With a single copy, leave it in rotation even on a 503, because it goes on taking connections until shutdown.